Priya, a senior engineer, always reads a tool's code before running it. Reviewing the instructions her team gives Claude for browser testing, she is surprised to find the opposite habit recommended and asks why.

The instructions are the webapp-testing skill from Anthropic's anthropics/skills repository, a Playwright toolkit for local web applications. It tells Claude to run its bundled scripts with `--help` first to see usage, then invoke them directly as black boxes:

```bash
python scripts/with_server.py --help
```

The stated reason is size. The scripts can be very large, so reading them would pollute Claude's context window. They exist to be called rather than ingested, and they handle common, complex workflows without that clutter.

Reading the code is allowed under one condition: Claude has already tried running the script and found that a customized solution is absolutely necessary.